`bot/` is a directory in the Agent Battle workshop, part of Anthropic's `anthropics/cwc-workshops` repository. It contains three components: the mineflayer bot, the Minecraft server and the relay client. In the workshop, an agent configured on Claude Managed Agents runs in Anthropic's cloud and drives this local bot over MCP. The bot connects outbound to the event server, and the cloud agent reaches it through that connection.